A school-timetabling agent needs two things trimmed: room-availability lookups it has already used, and reasoning left from earlier drafts of the schedule. Its developer is writing a constants file and wants the exact strings.

Both jobs belong to context editing on the Claude API, and three identifiers are involved. Tool result clearing is named `clear_tool_uses_20250919`. Thinking block clearing, which manages `thinking` blocks from earlier assistant turns, is named `clear_thinking_20251015`. Because context editing is in beta, requests carry the beta header `context-management-2025-06-27`. Each string ends in a different date, so they are worth copying exactly.

In the Python SDK, the header goes in `betas` on `client.beta.messages.create`, and a strategy is named by `type` inside `context_management`:

```python
betas=["context-management-2025-06-27"],
context_management={"edits": [{"type": "clear_tool_uses_20250919"}]},
```